**Should a C# client run every custom tool call that Claude Managed Agents emits?**

*I assumed that a custom tool event always means "execute this now".*

It depends on the evaluated permission. A custom tool is one your own code executes, and its calls appear in the beta event stream as `BetaManagedAgentsAgentCustomToolUseEvent`. Read the permission from the stream event with `e.EvaluatedPermission?.Raw()` and branch:

- On "allow", run the tool immediately.
- On "ask", get approval and send a `BetaManagedAgentsUserToolConfirmationEventParams`. An allowed call runs later, once the server echoes the processed confirmation.
- On "deny", do nothing, because the server answers a denied call.
- On any other value, refuse to run the tool and throw.

The final guard, with `call` as the event, is:

```csharp
if (permission != "allow" && permission != "ask" && permission != "deny")
    throw new InvalidOperationException($"Not running {call.ID}: its permission is '{permission}'");
```